**Do I need to stand up containers or servers to use programmatic tool calling on the Claude API?**

No. Anthropic's programmatic tool calling, which lets Claude invoke your tools from code, is a managed version of sandboxed execution. You enable it with a tool definition and have no infrastructure to run. Anthropic takes care of container management, code execution and secure tool call communication. The Python environment is opinionated, and both it and the instructions are optimized for Claude. It is safe and secure by default.

Pick it when you are on a supported platform and model and don't need your own execution environment. It requires code execution tool version `code_execution_20260120` or later. Claude Haiku 4.5 accepts those tool versions but doesn't support programmatic tool calling.